**Yesterday always looks quiet, and so does October**

A public library system tracks how often Cowork reaches staff tools through connectors. Its developer notices that the newest day on the chart is often low and that October 2026 is nearly flat. The libraries run Cowork sessions in the cloud, meaning in Anthropic-managed environments instead of on the user's machine.

The chart plots `connectors_used_count` from user activity in the Claude Enterprise Analytics API. The field appears in `cowork_metrics` and in `chat_cowork_unified_metrics.sessions`, and it counts the successful connector calls made in those cloud sessions. Two limits explain the shape:

- For dates before November 9, 2026, it leaves out most of those calls, and those dates are not restated.
- The most recent available day can be low until the next day's data arrives.

He can fetch the newest day again after the following day appears and mark pre-November 9 values as undercounts.